**Troubleshooting an /on-brand skill in Claude Cowork**

This entry covers /on-brand, a shared skill (a reusable command) that Claude Cowork builds from a folder of brand documents on your machine.

**The skill recommends brand rules but lets violations through.** Check whether your prompt defined a failure case. Wording such as "refuse off-brand patterns with a short reason" is the part that makes the skill enforce its rules and not just suggest them. Keep the request for a reason, because it teaches whoever receives the refusal.

**The draft covers the wrong parts of the brand.** When a prompt does not list the areas to cover, Claude has to guess what counts as brand. Spell them out, for example "color tokens, typography, spacing, and voice," and Claude reads those parts of your docs first.

**The structure or tone does not match how your team writes.** Put an example you like into the working folder. Claude matches its structure and voice.

**You cannot tell which parts of the draft need the closest look.** Add "flag anything you're not confident about" to the prompt. The flagged items show you where to begin your review.

**A scheduled task cannot reach the brand folder.** A scheduled task is a job Claude runs on a recurring schedule, such as a weekly refresh of the skill. To use a folder on your computer during that task, Claude needs the computer to be on and awake, with the Claude desktop app open. Confirm all three conditions for the time the task is set to run.